`ZoomMtg.inMeetingServiceListener()` subscribes to events in the Client View of the Zoom Meeting SDK for Web. It takes an event name and a callback that receives `data`. User events include `onUserJoin`, `onUserLeave` and `onUserUpdate`, and `onUserIsInWaitingRoom` covers the waiting room. `onReceiveChatMsg` delivers chat messages, `onRecordingChange` reports recording status, and `onShareContentChange` relates to screen sharing. `onJoinSpeed` provides join performance metrics, which are useful for performance monitoring dashboards.

```javascript
ZoomMtg.inMeetingServiceListener('onUserJoin', (data) => {
  console.log('User joined:', data);
});
```